To match consequences to the seriousness of a violation, Anthropic's claude-code-playground repository on GitHub uses four steps that run from a private written warning up to a permanent ban from public interaction within the community. The inspiration credited for this scheme is Mozilla's code of conduct enforcement ladder (https://github.com/mozilla/diversity). In the Code of Conduct of anthropics/claude-code-playground, the steps carry the name Community Impact Guidelines.